**Q: Slightly nervous question: Claude wrote my sales report, and now I have to present it. How do I make sure I really understand what's in it?**

Have Claude quiz you. After it generates the report in Claude.ai, continue the conversation and ask it to question you on the findings the way your manager would. Tell it to go beyond the figures:

> Quiz me on this report's findings as my manager would. Besides the numbers, ask about the trends, what's driving them, and why they matter.

Answering those questions checks that you have absorbed the analysis and grasp the overall picture before you walk into the meeting.